**I put an `.npmrc` in my Claude Code plugin's root, and the automatic dependency install seems to ignore it. Also, is there a time limit on that install?**

The file is ignored by design. Claude Code runs the package manager in a separate folder that contains only a copy of the checked dependency list, so npm and Bun never read the plugin's `.npmrc`, `.env` or `bunfig.toml`. Once the install succeeds, Claude Code moves the resulting `node_modules` into the plugin.

There is a limit of 60 seconds. Claude Code stops an install that runs longer and treats it as failed. In that case the plugin still loads, but the parts that rely on the missing packages may not work.